**Q: How is the Horizon3 NodeZero plugin supposed to fit into an AI workflow? Would I be jumping between tools?**

The Horizon3 NodeZero listing in the Claude marketplace says you would not need to. It presents the plugin as a way to make NodeZero a native part of AI workflows, covering three steps "without switching tools": launching tests, analyzing findings and confirming remediation, which means checking that a fix worked. The listing also says the plugin lets users "rapidly launch assessments and ingest results to fuel agentic verification workflows," that is, workflows in which an AI agent carries out the checking. These are the listing's own claims about the plugin.